**Disable message threads in the beta tool runner: how?**

Pass the `thread` option when you create the runner. Python (`anthropic` 2.2.0 or later):

```python
tool_runner(..., thread=False)
```

TypeScript (`@anthropic-ai/sdk` 1.2.0 or later):

```typescript
toolRunner({ ..., thread: false })
```

The `...` is the rest of your runner's arguments. A message thread is a beta feature of the Claude Messages API that keeps the conversation on the server for a short time, so later requests send only new messages. In SDK releases that ship the thread helper, the beta tool runner uses one by default on platforms that support threads. The usual reason to turn it off is code that changes `system` or `tools` mid-run, which a thread doesn't allow between turns.